Super Teacher, which builds an AI tutoring platform for elementary schools, shortened its development time by using Claude. Anthropic's case study of the company reports that the time fell from weeks to hours for many of its projects. The claim is limited to many projects and is not stated for all of them. The case study says this impact on development speed transformed how Super Teacher builds educational tools.